**How do I open agent view in Claude Code?**

There are two ways. If you are already inside a Claude Code session, press the left arrow, which works from any session. If you are at the terminal, run this command:

```
claude agents
```

Either route brings up agent view, the list of all your Claude Code sessions that Anthropic introduced on May 11, 2026. The same `claude agents` command is also how you opt in to the feature, which launched as a Research Preview.